Every three months, a strategy analyst at an HR-software firm opens Claude Cowork and retypes the same setup from a note on her desktop: the names of the rivals, how she likes the comparison laid out, and what was concluded last time. Once she forgot a competitor entirely.

A project in Claude Cowork removes that ritual. She already has a working folder, the folder on her machine that Claude reads her product documents from and writes the matrix and gap brief back to. She creates a project from that folder, and her competitor list, instructions and memory stay attached to it. The step is recommended when a competitive teardown is refreshed every quarter, since the next round starts with that context already in place and she no longer depends on her desktop note.